Prophecy DataGPT, available as a plugin in the Claude marketplace, lets a company grow a knowledge graph from its catalogs, according to Prophecy. The company says this knowledge graph learns from every approved workflow. Prophecy lists the feature among the plugin's benefits for data teams and IT.